Running a test suite, linting code and validating output against a schema are jobs a separate checking agent can do well. So are comparing documents with policy requirements or outputs with rules, confirming before delivery that generated content matches its specification, and checking the claims or citations inside generated content. Anthropic's January 2026 article "Building multi-agent systems: When and how to use them" groups these under quality assurance, compliance checking, output validation and factual verification, the four areas where it says verification subagents are effective.